Diego, the only infrastructure person at a small tutoring startup, has registered his company's bucket with Anthropic and the apply succeeded. He now wants to know what connects that bucket to the workspace his app runs in.

With the Anthropic Terraform provider (public beta), the registered bucket is External Storage, `anthropic_beta_external_storage`. Anthropic writes inference data to it from each workspace it is attached to, so creating the storage is only part of the job. To use it, the storage is attached to a workspace, and that attachment is made on the workspace side, with `inference_data_privacy` on `anthropic_beta_workspace`.

Diego's remaining step is to edit the `anthropic_beta_workspace` for his app and attach the storage through `inference_data_privacy`. Any other workspace that should write to the same bucket needs the storage attached as well.